An agent given an open-ended job may make many model requests, and its owner may want the cost to stop at $5. In Claude Managed Agents (beta), the platform can enforce that limit itself. It keeps pricing what the session consumes at public list rates, and every thread pauses before its next model request once list cost hits the cap. The feature is the session budget, whose amount is in cents (`"500"` for $5), and it is preferred over your own code that polls `usage` and stops the session.